**Worked example: tracking tokens through a form-filling request**

Suppose Claude has a custom Agent Skill called `pdf-processing`. Skills are directories on a virtual machine, inside a code execution environment where Claude can access files, issue bash commands and run code. This directory has `SKILL.md` for the main instructions, `FORMS.md` as a guide to filling forms, `REFERENCE.md` as a detailed API reference, and a `scripts/` folder with the utility script `fill_form.py`. Assume that the instructions mention all three bundled files.

A user asks Claude to fill out a PDF form. The table follows what enters the context window at each step.

| Step | What Claude does | What enters context |
| --- | --- | --- |
| Startup | Loads the metadata | `name` and `description`, about 100 tokens |
| Request matches the description | Reads `SKILL.md` with bash | The instruction body, under 5k tokens |
| Instructions point to the form guide | Reads `FORMS.md` with another bash command | The text of that guide |
| Instructions mention the script | Runs `fill_form.py` through bash | The script's output only |

Two things never reach the context window in this run. The first is the code inside `fill_form.py`, because bundled scripts are executed and only their results come back. The second is `REFERENCE.md`, assuming that the task doesn't call for the API reference. A bundled file costs no tokens until it is accessed, so it stays on disk for free.

A request for a plain text summary would follow a shorter path. Claude would still read `SKILL.md`, but it would leave `FORMS.md` unread because no form filling is involved.